Looping over the participants of a Zoom meeting with the Windows Meeting SDK starts from the participants controller, whose `GetParticipantsList()` method supplies the user IDs as unsigned integers. The code reads how many there are, then takes them one at a time by index `i`:

```cpp
int count = participantList->GetCount();
unsigned int userId = participantList->GetItem(i);
```

In this snippet `participantList` has the type `IList<unsigned int>*`. The partner-built Zoom plugin's guide presents the loop as the common way to handle the SDK's `IList<T>` collections.